When a cloud environment in the beta Claude API is updated, settings that should stay the same do not need to be sent again, because anything omitted retains its existing value. This holds for top-level config fields such as `networking` and `packages`, and for fields of the `limited` network policy such as `allowed_hosts`. The fields involved default to null and belong to two request objects, `BetaCloudConfigParams` and `BetaLimitedNetworkParams`. An update carrying this policy would keep the stored host list:

```json
"networking": {"type": "limited", "allow_mcp_servers": true}
```